**Fifty hosts, generated names, and the MCP server's own host**

Fifty is the most hosts a developer can enter for a Claude connector's uploads and downloads, and the count spans all regions together. Storage that generates its host names is covered by a wildcard entry like `*.downloads.example.com`. Other entries are full host names, one for every place Claude delivers files to or fetches them from, including the MCP server's host when files pass through it. These entries make up the request under **File hosts** in the developer portal for file transfers, a feature on an experimental MCP extension.